**Q: `confirm_routing` in the commercial-legal plugin: what is it, and is it on out of the box?**

It is on by default. In the commercial-legal plugin of Anthropic's claude-for-legal repository, `confirm_routing` is a review workflow preference that controls what happens when the reviewer starts on a contract. With it on, the reviewer first confirms the routing decision with the user, meaning which skill or skills will run and which exhibits attach to which skill. The alternative is for the reviewer to proceed silently. The plugin's cold-start interview, the first-run setup that writes the team's practice profile, asks which of the two behaviors the user prefers.